A car-rental company's reporting service slices time into one-day windows, each with a start and an end, and queries every data feed that way. Pointed at the list of cloud sessions and filtered on last activity, its first call fails.

The Claude Compliance API's remote session list, `GET /v1/compliance/apps/sessions/remote`, conflicts with this design in two ways. First, an `updated_at` filter sent without `order_by=updated_at` returns a 400 `invalid_request_error`:

```text
updated_at filters require order_by=updated_at, which takes updated_at.gte and updated_at.gt.
```

Second, the window cannot be closed: `updated_at.lt` and `updated_at.lte` are not available on this endpoint. A valid request has a start only:

```text
GET /v1/compliance/apps/sessions/remote?order_by=updated_at&updated_at.gte={start}
```

On the first page, `{start}` must fall within the last 30 days, and `organization_ids[]` is the only filter that can accompany it.